**One domain fails with a CSP error while the others work**

*Odd one. My MCP App lists three API origins for Claude. Two are fine, and the third throws a Content Security Policy error in the browser console. If my config were broken, wouldn't all three fail?*

Not in Claude. For the `connectDomains` and `resourceDomains` fields of an MCP App's `_meta.ui.csp` declaration, Claude drops an entry that it can't read and applies the rest. A request to a dropped origin then fails with a Content Security Policy error in the browser console, which matches your symptom.

Check how the failing entry is written. Each entry should start with its scheme, such as `https://` or `wss://`:

```json
{
  "_meta": {
    "ui": {
      "csp": {
        "connectDomains": ["https://api.example.com", "wss://live.example.com"]
      }
    }
  }
}
```